**Q: Our users keep chatting while the summary is generated in the background. Do those newer turns, and Claude's reasoning in them, get lost when I swap the summary in?**

They survive. With on-demand compaction on the Claude API (beta `compact-2026-09-04`), the `compaction` block replaces only the messages that the compaction request carried. Everything appended after you sent that request stays in the history behind the block, `thinking` blocks included.

Under preserved thinking, the API checks each replayed `thinking` block's signature against the conversation before it, and the thinking in these kept turns keeps passing that check. This assumes you edit nothing already sent, keep `system` and `tools` as the compaction request had them, use a model that can read the thinking, and ran the compaction on a model with preserved thinking.